**Why is there no Transcript for some requests from last week?** *Claude Platform, Enterprise Frontier Safeguards. We do have a Case bucket. The Compliance API was off for a couple of days. Can I fetch the Transcripts over HTTP instead?*

The gap matches the days when the Compliance API was off, and switching routes won't help. On Claude Platform, a request that you send while the Compliance API is off has no Transcript in your Case bucket (the bucket in your cloud account for readable Safety Cases and Transcripts) and none through the Safety Cases API. Transcripts are what your team uses, alongside your own logs, to investigate a Safety Case. Leave the Compliance API on, even if you work only from files. Enterprise Frontier Safeguards is in beta.